Next month a board-game publisher moves its Slack setup for Claude from manual edits in claude.ai to a mix of clicks and scripts. The developer wants a single log to debug from and plans to switch logging on "once things settle."

That order would lose the migration. The Activity Feed records Claude Tag changes only while the Compliance API is on for the organization. Changes made before it was first turned on, or during any period when it is off, are not recorded. The Compliance API therefore has to be on before the work starts.

From then on, one feed query is enough. A change made in claude.ai and a change made with the Claude Tag API (beta, Claude Enterprise organizations only) record the same events. A few changes, such as replacing a secret, are exceptions.